A geneticist asks an AI tool how two genes interact, and she suspects that the published evidence is thin. Her worry is a confident, invented explanation that sends her lab down the wrong path.

FutureHouse, a nonprofit that builds scientific agents on Claude, cited this concern among its reasons for choosing the model. In Anthropic's case study, FutureHouse's Skarlinski said: "Claude is a very discerning model. When evidence is insufficient, it will clearly indicate this rather than hallucinating an answer, which is crucial when explaining molecular mechanisms or gene interactions." Hallucinating here means producing an unsupported answer as though it were fact. This is Skarlinski's assessment; the quotation names no model version, and the only version named in the case study is Claude 3.7. Recognizing uncertainty was the first of three capabilities FutureHouse listed for its selection.